**Working on frontend and backend repos in one Managed Agents session (Ruby)**

A task that spans two GitHub repositories fits in one Claude Managed Agents session. The frontend can be mounted at `/workspace/frontend` and the backend at `/workspace/backend`. Each mount is a separate hash with an address, path and token, and the Ruby SDK receives them as `github_repository` entries in `resources:`.

```ruby
client.beta.sessions.create(
  agent: agent.id,
  environment_id: environment.id,
  async_tools: {type: "enabled"},
  resources: [
    {type: "github_repository", url: "https://github.com/org/frontend",
     mount_path: "/workspace/frontend", authorization_token: "ghp_your_github_token"},
    {type: "github_repository", url: "https://github.com/org/backend",
     mount_path: "/workspace/backend", authorization_token: "ghp_your_github_token"}
  ]
)
```